**How to use messages between Claude Code projects**

Messages between projects are sent from the project conversation of a Claude Code project (public beta). Say what to send and name the project it goes to, for example:

- "Tell my Payments API project that the v2 endpoint is live"
- "Ask my Docs site project which pages still mention the old endpoint"

If Claude in the other project replies, the reply appears in the conversation you sent the message from. Pro, Max, and Ultra plans have the feature, while Team and Enterprise plans need an Owner to enable it first.